**Four mistaken beliefs about prefills in the Claude Messages API**

A prefill is text placed in a final `assistant` message for Claude to continue. Claude 4.5 and earlier models accept one unless the model is retired on the platform in use. All other models return a 400 error.

*"A trailing space in the prefill is harmless."* On Claude 4.5 and earlier models, a prefill that ends with whitespace gets a 400 error. `The answer is (` is accepted, while the same text followed by a space is rejected. The error's `message` names the cause.

*"A prefill and structured outputs can reinforce each other."* They can't share a request. When `output_config.format` is set together with a prefill, those models return a 400 error, again with an explanatory `message`. Structured outputs do the job without a prefill: they make the response follow a JSON schema, and an `enum` in that schema restricts a value to fixed options, apart from capitalization on Claude 5.5 and earlier models.

*"No error means extended thinking ran."* On Claude 4.5 and earlier models, a prefilled request with `thinking.type` set to `enabled` goes through without an error, but the API treats thinking as off. The response contains no `thinking` block.

*"A system prompt instruction is an exact substitute."* A prefill fixes how the response begins. An instruction in the request's `system` field offers no such guarantee, so code that switches from one to the other should check the text that comes back.